The marker `prior-art-status: needs-evidence` appears in patent charts built with the `/claim-chart` skill of Anthropic's litigation-legal plugin. When Claude maps a claim element against a prior-art reference, the skill tells it to flag whether the reference qualifies as prior art, looking at §102(a)(1), (a)(2) and (b) and at the AIA versus pre-AIA cutoffs. The marker is applied when that status isn't obvious.